**Setting `ApiKey` to null should be the same as not setting it, shouldn't it? Asking about `AnthropicClient` in C#.**

They behave differently. In the Anthropic C# SDK, any assignment to `ApiKey`, null included, stops the client from reading an `ant auth login` profile. An app that depends on that profile has to leave the property untouched and use `AnthropicClient client = new();`.

This matters when the key comes from an environment variable that might be missing, because the lookup would then assign null. Throw in that case:

```csharp
AnthropicClient client = new() {
    ApiKey = Environment.GetEnvironmentVariable("MY_API_KEY") ?? throw new Exception("MY_API_KEY is not set")
};
```

With the `?? throw`, an unset `MY_API_KEY` raises an exception that names the problem instead of putting null into `ApiKey`.